figma-context-mcp is an existing MCP (Model Context Protocol) server whose job is to expose Figma designs to Claude. When it is connected to Claude Code, Claude gains access to designs kept in Figma as part of the development workflow. Like other MCP servers, it attaches to the MCP client built into Claude Code and is added with `claude mcp add`.